Tennr is a patient orchestration platform that helps providers get patients into the right care setting faster by automating intake, documentation, authorization and scheduling work. In July 2026 it launched recruiting.tennr.com, an internal offer presentation portal built in Claude Code, and made Claude Tag (Anthropic's beta Slack teammate) the portal's primary maintainer through a dedicated Slack channel. Anthropic's September 2026 article said that recruiters, People team members, hiring managers and RevOps @-mention Claude with plain-language requests, and Claude ships the code change, deploys it, and reports back.